**One of our Slack channels needs Claude to reach more than the rest of the company gets. How do I give extra access to just that channel?**

Add it on the channel's own page in the Claude Tag admin settings:

1. Go to `claude.ai/admin-settings/claude-tag` and select the **Channels** tab.
2. Open the page for that channel.
3. Click **Add** under **Claude's access**.
4. Pick what to add, such as **Connector**, **Domain**, or **Bundle**.

A bundle is a named set of connectors, repositories, domains, plugins, and instructions. Whatever you add goes on top of the default, because a channel inherits what's set above it and its own access adds to that. Selecting **Slack** on the **Channels** tab would change things everywhere.